**CentOS 8/9 build, XCB and Mesa packages for the Zoom Meeting SDK**

The Meeting SDK Linux reference in the partner-built Zoom plugin (anthropics/knowledge-work-plugins) installs three core package groups with yum on CentOS 8/9. They are the build essentials, the XCB libraries, and the OpenGL/Mesa packages, which the reference notes are for runtime.

```bash
# Build essentials
sudo yum install cmake gcc gcc-c++

# XCB libraries
sudo yum install \
    libxcb-devel \
    xcb-util-devel \
    xcb-util-image \
    xcb-util-keysyms

# OpenGL/Mesa (for runtime)
sudo yum install \
    mesa-libGL \
    mesa-libGL-devel \
    mesa-dri-drivers
```